**Writing an HTTP client that handles both skills and agents**

A shared HTTP helper that talks to Claude Platform has to decide, per request, whether a beta header is required. Calls that manage custom skill definitions can go without one, because they belong to the separate Skills API, which has left beta. Calls that create a Claude Managed Agents agent, including an agent that references those custom skills, do use one. Its value is `managed-agents-2026-04-01`.